**Q: I ported a Python routine that predicts Claude's resized image dimensions into another language. Nearly everything matches, but now and then the height is one pixel off. Where should I look?**

Check the rounding. For a landscape image, the calculation derives the height from a candidate width `w` and the aspect ratio (`aspect = width / height`):

```python
h = max(round(w / aspect), 1)
```

Python's `round()` sends exact halves to the even neighbor, so `round(2.5)` is 2 and `round(3.5)` is 4. The Claude API's resize calculation rounds the same way. A port that always rounds halves upward will disagree with the API whenever the value lands exactly on a half with an even number below it. Use round-half-to-even in the ported version.